**Smart Recording and Meeting Summary as prerequisites**

Smart Recording and Meeting Summary are Zoom AI Companion features. The zoom-mcp skill in the partner-built Zoom plugin for Claude gives them as examples of feature prerequisites for useful semantic retrieval and recap-linked content through the Zoom MCP server, Zoom's hosted Model Context Protocol surface. The skill adds a condition: these features do not replace the required OAuth scopes, which are still needed.